A Claude Managed Agents configuration built with the launch-your-agent skill is fully determined by one artifact: `build-sheet.json` together with human-readable files, collectively called the build sheet. It is filled in through conversation with the founder, and every reply settles at least one primitive choice, such as which tools the agent gets or when it runs. Because answers translate into configuration this way, the skill's guide says its founder interview "is not a form" and calls it a "mapping exercise".